Below every answer, a hiking-trail Q&A site prints "information current through" and a date. The developer sees two dates for Claude Haiku 4.5, Feb 2025 and Jul 2025, and is tempted to print the later one.

Feb 2025 is the better fit. It is the reliable knowledge cutoff, meaning the date through which the model's knowledge is most extensive and reliable. Jul 2025 is a separate figure, the training data cutoff of Claude Haiku 4.5.

Should the site change models, the label changes too. The reliable knowledge cutoff is Jun 2026 for Claude Haiku 5.5 and Claude Fable 5.2, and Oct 2026 for Claude Opus 5.6 and Claude Sonnet 5.6. Among these models, Claude Opus 5.6 and Claude Sonnet 5.6 have the most recent one.